One hour of validity, one workspace, and two permitted actions (send messages, count tokens) define the credential a device holds when an app authenticates to Claude through Apple's App Attest. Missing from it is any end-user identity: what gets identified is the app, so your own app code has to handle anything done per user. These limits describe the App Attest access tokens that Anthropic issues for the `.appAttest` mode of Claude for Foundation Models, a Swift package in beta.